Priya maintains a Python agent that reads customer log files through the Claude API. After twenty reads her requests are enormous, so she has written a loop that walks the message list and blanks out old file contents by hand.

The Claude API offers this as tool-result clearing, which runs server-side. It replaces old `tool_result` blocks with a short placeholder, keeps the `tool_use` blocks that record each call, counts tokens and preserves block pairing. The feature is in beta and needs two things in the request: the beta `context-management-2025-06-27`, and an edit of type `clear_tool_uses_20250919` in the `edits` array of `context_management`.

```python
betas=["context-management-2025-06-27"],
context_management={
    "edits": [
        {
            "type": "clear_tool_uses_20250919",
            "trigger": {"type": "input_tokens", "value": 30_000},
            "keep": {"type": "tool_uses", "value": 4},
            "clear_at_least": {"type": "input_tokens", "value": 10_000},
        }
    ]
},
```

Cleared content is gone until her agent calls the tool again.